**Honestly, juggling three connect tokens for one Claude Enterprise MCP tunnel feels like busywork. What do I actually get out of it?**

You get revocation that affects one install only. When each install of the tunnel stack has its own connect token, revoking one token keeps the other clusters or hosts connected.

Removing an install shows the difference. With separate tokens, you ask an Owner to find the departing install's connect token by name on the tunnel's page and revoke it, along with any setup token that the install got. With a shared connect token, you have to keep that token through the removal and then finish by replacing it on the install that shares it.